**Is there a Claude plugin for running Google Ads without clicking through the Ads interface?**

One option is "OG for Google Ads: Manage, Audit & Report", a plugin listed in the Claude marketplace at claude.com/marketplace/plugins. Its listing describes the purpose in one sentence: "Manage your live Google Ads account in plain words." You say what you want in ordinary language, such as asking for an audit of the account or a change to a budget. The word "live" means the plugin works on your real Google Ads account. The listing page has an "Add to Claude" link for adding the plugin.